**Worked example: pricing one change to a 101,000-token cached Claude conversation**

A developer must add an instruction and adjust effort deep into a Messages API conversation that sits in the prompt cache. Anthropic's October 2026 measurements give the prompt-side cost of one request at list prices, for about 101,000 tokens with no tools, adaptive thinking, the 5-minute cache, a system prompt breakpoint, and automatic caching.

| Model | System prompt edit | Mid-conversation system message | Top-level effort change | Per-message effort change |
| --- | --- | --- | --- | --- |
| Claude Fable 5.1 | $1.26 | $0.026 | $1.02 | $0.025 |
| Claude Opus 5.5 | $0.50 | $0.020 | $0.41 | $0.020 |
| Claude Sonnet 5.5 | $0.25 | $0.010 | $0.20 | $0.010 |

**Step 1: the instruction.** Dividing the first column by the second, the edit costs 25 times the system message on Claude Opus 5.5 and Claude Sonnet 5.5, and about 48 times on Claude Fable 5.1.

**Step 2: the effort change.** The per-message route saves $0.39 on Claude Opus 5.5 ($0.41 minus $0.020) and $0.19 on Claude Sonnet 5.5.

**Step 3: Claude Haiku 5.5.** This prompt exceeds 100,000 tokens, so Claude Haiku 5.5 bills it at long context prices. The edit came to $0.063, the top-level effort change to $0.052, and a cache read to $0.005.

**Step 4: check for a hidden rewrite.** A first per-message effort change may introduce a beta header mid-conversation. On October 21, 2026, Anthropic tried that on all four models at 5,000 tokens, and on all except Claude Fable 5.1 at 100,000 tokens. In all 54 trials, the request read the full cache left by the one before it. System messages with no beta header did likewise in all 15 trials. Neither added a rewrite to the estimate.